A good description of an initiative for compliance review states the concrete plan, the place and the data. Location belongs in it because requirements differ from one jurisdiction to another, and the personal data involved belongs in it because that determines most of the requirements. On specificity, the vague phrase "marketing campaign" is weaker than "We want to email all our users". These are the three tips that the compliance-check skill in Anthropic's Legal Productivity Plugin gives to people running `/compliance-check`.